**Who chooses the models for a migration**

The user, not a preset default, decides which model tier handles each phase of a migration run with Anthropic's Claude Code Migration Kit. Claude's role is advisory: its feasibility report proposes a tier per phase for the specific repo and justifies each in a single line. The user settles the matter at the feasibility gate. Those choices then flow into prompts 01 through 06, all of which accept them as explicit `[model]` parameters.